# Worked example: one in-app survey traced through Claude compliance activities

An organization admin runs an in-app survey for one group and one department. The Claude API endpoint `GET /v1/compliance/activities` returns the following records, shortened here to the fields under discussion.

The launch produces `claude_survey_created`, which is written when an admin launches a survey to its chosen audience, whether it opens immediately or at a scheduled start time:

```json
{
  "type": "claude_survey_created",
  "survey_id": "srvy_01HX...",
  "all_members": false,
  "audience_group_ids": ["rbac_group_01HX..."],
  "audience_departments": ["Engineering"],
  "audience_cost_centers": []
}
```

Because `all_members` is false, the survey was opened to members who, at launch, were in any of the selected groups, departments or cost centers. Groups are given as tagged IDs. "Engineering" is the value exactly as the organization's identity provider sends it through SCIM, and cost center values would follow the same rule. The empty `audience_cost_centers` list shows that this survey did not target by cost center.

The admin then stops the survey before its end date, which ends the collection of responses:

```json
{ "type": "claude_survey_closed", "survey_id": "srvy_01HX..." }
```

Had the survey run until its end date, this record would not exist, because that moment records no event.

Later the admin deletes the closed survey:

```json
{ "type": "claude_survey_deleted", "survey_id": "srvy_01HX...", "response_count": 42 }
```

The deletion is permanent and removes every response collected for the survey. `response_count` shows that 42 submitted responses were deleted with it.